A hedge fund analyst updating her model cares most about what the company says it will earn next year, and she is tired of finding that figure halfway down a list of operational wins. The equity research template of the S&P Global tear-sheet skill, in Anthropic's `anthropics/financial-services` repository, puts it first. If management issued forward guidance, meaning its own outlook for coming results, that becomes the first bullet under Recent Earnings Highlights with a bold prefix. The skill's example is:

```
**Guidance:** FY2026 EPS of $19.40–$19.65, implying 9–10% growth; organic revenue growth of 6–8%.
```

The skill's reason is that guidance is "the single most actionable forward-looking data point for an analyst", so it should not be buried among operating highlights. The rule applies only when management actually provided guidance.